A developer of a fitness-coaching app is chasing one stubborn case: a request that the Claude API declines, returning `stop_reason` set to `refusal`. He has been adding print statements to work out why it was refused and which model handled it.

API tracing on Claude Platform already records both details. A traced request has a span, its entry in the trace, and that span contains the refusal category and the model that served the request. Reading the span tells him what kind of refusal occurred and where.

Next he rewords the request and sends it again. If the reworded version is declined too, he can contact Anthropic support, following the steps at https://support.claude.com/en/articles/9015913-how-to-get-support, and he includes the request ID in his message.